# Comparison: Reaching One Person's Records in the Claude Compliance API

Starting from a `user_...` ID, the way to find a person's records in the Compliance API depends on the record type. The IDs come from List organization users. A typical eDiscovery flow lists users for one or more organizations, narrows them against your own external records, and passes the remaining IDs to chat and project queries.

| Data | How to select by person |
| --- | --- |
| Activity Feed | `actor_ids[]` filter |
| Chats and messages | `user_ids[]` filter |
| Remote sessions | `user_ids[]` filter |
| Local sessions | No user filter; read `user.id` on each session object |

The two session lists differ on organizations too. Remote sessions can be narrowed with `organization_ids[]`, while the local session list has no organization filter.

After retrieval, records usually need an organization attached. Activity Feed, chat, project, and session records carry `organization_uuid`, which holds the same value as `uuid` in List organizations, so a direct equality join works. An `org_`-prefixed `organization_id` also appears on Activity Feed, chat, and project records and points to the same organization. Chat and project records deprecate it, so `organization_uuid` is the field to use there.

Former members need separate handling. List organization users includes a person only during active membership, and removal takes effect in that list immediately. The `user_...` ID keeps working as the index to their historical activity, which the Activity Feed serves for the full retention window.